When Claude Code fails to pick up Claude Models on Google Cloud (Anthropic managed), shown by a login request or by `on Google Cloud` missing from the `API provider` line of `/status`, part of the fix is deleting environment variables. The ones to delete, in the shell and in settings files alike, are `CLAUDE_CODE_USE_BEDROCK`, `CLAUDE_CODE_USE_FOUNDRY`, and `CLAUDE_CODE_USE_ANTHROPIC_AWS`. One similar-looking variable does not need to go: it is fine to leave `CLAUDE_CODE_USE_VERTEX` in place.